`<REDACTED>` is the placeholder that the `ant` CLI prints where an API key would otherwise show in a `--debug` trace. The CLI, Anthropic's command-line tool for the Claude API, sends the API key in the `Authorization` header. When `--debug` prints the HTTP request to stderr, the header name and the word `Bearer` remain visible and the key does not:

```text
Authorization: Bearer <REDACTED>
```

The line therefore shows that the header is part of the request without revealing the key's value.